**Why an unchanged renewal can be blocked**

An attestation on the Security posture page in claude.ai can carry a comment that the current user cannot see, and saving the attestation might delete it. To avoid that loss, the page blocks the save. Keeping the existing value does not get around the block, since a renewal with the same value is treated just like a switch to a different value. This deliberate behavior is a refused save, and the page reports it with a message about the attestation's comment.